Viktor manages developer tooling at a company that runs Claude Code through Amazon Bedrock. A plugin that should pass log output to Claude in the background does nothing on some engineers' machines, and those machines have older installs.

The component involved is a plugin monitor, a background shell command whose output reaches Claude as notifications. Monitors have a minimum version in certain setups. On Amazon Bedrock, Claude Platform on AWS, Google Cloud's Agent Platform, or Microsoft Foundry, they require Claude Code v2.1.310 or later. The same minimum holds when `DISABLE_TELEMETRY` or `CLAUDE_CODE_DISABLE_NONESSENTIAL_TRAFFIC` is set. The requirement applies when feature-flag fetching is off.

Viktor should bring the affected machines to v2.1.310 or later. He should also confirm that the sessions are interactive, because monitors don't start with the `-p` flag.